# How to review and act on a connector request with the Anthropic Python SDK

These steps use beta resources under `client.beta.organization` in the Anthropic Python SDK. Every call about one specific request or block takes a `directory_connector_id`, the identifier that these resources use in their paths.

**1. Find the request.** `connector_requests.list(**params)` returns a `SyncPageCursor[BetaConnectorRequest]` from GET /v1/organizations/connector_requests. If you already have the ID, `connector_requests.retrieve(directory_connector_id, **params)` fetches one `BetaConnectorRequest` from GET /v1/organizations/connector_requests/{directory_connector_id}.

**2. See who asked.** The nested `requesters` resource lists the requesters of a request. `connector_requests.requesters.list(directory_connector_id, **params)` calls GET /v1/organizations/connector_requests/{directory_connector_id}/requesters, and the result is a `SyncPageCursor[BetaConnectorRequestRequester]`.

**3. Approve or deny.** Approval is `connector_requests.approve(directory_connector_id)`, a POST to /v1/organizations/connector_requests/{directory_connector_id}/approve that takes nothing but the ID. Denial is `connector_requests.deny(directory_connector_id, **params)`, a POST to /v1/organizations/connector_requests/{directory_connector_id}/deny that can carry extra params. Either call returns a `BetaConnectorRequest`.

**4. Set or remove a block if you need one.** Connector request blocks are a separate resource, and it has no `create` method. Call `connector_request_blocks.set(directory_connector_id)`, which sends POST /v1/organizations/connector_request_blocks/{directory_connector_id} and returns a `BetaConnectorRequestBlock`. To take the block away, call `connector_request_blocks.delete(directory_connector_id)`, which sends DELETE to that same path and returns a `BetaDeletedConnectorRequestBlock`.

```python
def decide(client, directory_connector_id, approve):
    requests = client.beta.organization.connector_requests
    requesters = requests.requesters.list(directory_connector_id)
    if approve:
        result = requests.approve(directory_connector_id)
    else:
        result = requests.deny(directory_connector_id)
    return requesters, result


def block(client, directory_connector_id):
    blocks = client.beta.organization.connector_request_blocks
    return blocks.set(directory_connector_id)
```